**Code review: "Make the build tool async"**

*Change under review:* a Python agent on the Claude Messages API has a build tool that takes minutes. The author switched the client to `AsyncAnthropic` and decorated the build function with `@beta_async_tool`, stating that this enables Claude's async tools feature so that Claude keeps working during a build.

**Comment 1: these are different things.** `AsyncAnthropic` and `@beta_async_tool` concern async functions in Python code. The async tools feature of the Messages API is unrelated to them, so this change does not turn it on.

**Comment 2: the switch is in the result.** A call becomes async when the application answers it with a `tool_result` block that has `status` set to `"running"`, and follows up later with another `tool_result` for that call. Start the build, then reply immediately with something like this:

```json
{ "type": "tool_result", "tool_use_id": "toolu_01", "content": "The build is still running.", "status": "running" }
```

Leave the build tool's definition untouched, since the feature needs no edit there.

**Comment 3: the wait tool is missing.** Add `{ "type": "wait_20261101", "name": "wait" }` to `tools`. Claude calls it once it has run out of things to do or say before a result comes in. Our loop has to answer that call, which makes the waiting our job.

**Comment 4: no header to look for.** The change description asks which beta header async tools need. They have none of their own.

*Verdict:* changes requested. Please add the running result, the later result, and the `wait` declaration.